**Q: How do I tell whether a Claude Managed Agents job is big enough to justify several agents? Mine range from summarizing one file to verifying claims against lots of sources.**

Look at whether the job splits across agents or has many pieces. The Claude Managed Agents feature for that is dynamic workflows, enabled with `multiagent: {type: "multiagent_20261001", workflows: {type: "enabled"}}` plus a system prompt line saying which tasks call for a workflow run. Typical fits are reviewing hundreds of documents, cross-checking many sources, and repeating one step across many items.

Your verification job matches the cross-checking case. Summarizing one file is a simple job, so leave workflows off there. Leave them off as well when the agent's cost must be kept down: each agent in a run uses tokens, which is also why such a session needs a budget.